**`resumption_token_required`**

`resumption_token_required` is an HTTP 400 error in the Claude API beta Messages reference. It means that, with `resumption` enabled, only a token can continue the response in question. The caller should send the token from the paused response. If that response has no token, two options remain: start a new turn or disable `resumption`.

```
error_code: "resumption_token_required"
details: BetaResumptionTokenRequiredErrorDetails
```